# A write-spec Session from First Question to Follow-Up

The write-spec skill, found in the product-management plugin in Anthropic's anthropics/knowledge-work-plugins repository, prescribes a five-step sequence for Claude when it writes a product requirements document (PRD). The steps run in this order.

**Step 1: Understand the feature.** Claude asks the user what they want to spec.

**Step 2: Gather context.** Questions follow on five subjects. What problem does the feature solve, and for whom? Which user segments does it serve? How will the team know it worked? What technical, timeline, regulatory or dependency constraints apply? Has it been attempted before, and do solutions already exist? The skill warns against asking all of these at once. Claude is to keep the exchange conversational, lead with the questions that matter most, and fill remaining gaps as it goes.

**Step 3: Pull context from connected tools.** Related material is drawn from the user's tools where they are connected.

**Step 4: Generate the PRD.** In the draft, requirements are sorted into three tiers, Must-Have (P0), Nice-to-Have (P1) and Future Considerations (P2), and each comes with acceptance criteria. Success metrics are divided into leading indicators, which change quickly, and lagging indicators, which change over time, with specific targets attached.

**Step 5: Review and iterate.** Once the draft exists, Claude is instructed to ask whether any sections need adjustment and to offer to expand particular ones. It is also told to offer follow-up artifacts, for which the skill lists a design brief, an engineering ticket breakdown and a stakeholder pitch.